# Security briefing: how text from an MCP server can reach your shell

Consider a Claude Managed Agents agent (beta, header `managed-agents-2026-04-01`) whose self-hosted sandbox worker serves the built-in toolset together with tools wrapped from an MCP server. A wrapped tool is an MCP tool declared on the agent as a custom tool and called by the worker.

**The path.** The server controls three pieces of text: each tool's name, its description, and its results. All three enter the model's context like any other tool's, and all three are untrusted input. They can influence how the agent uses its other tools, and one of those tools is `bash` on the worker host.

**First control: the server.** Wrap only servers that you operate or trust.

**Second control: the tool list.** Declare only the tools you intend the agent to use. In Python, filter the server's list before building declarations:

```python
INTENDED = {"get_ticket", "search_tickets"}

listed = await mcp_session.list_tools()
custom_tools = [
    {
        "type": "custom",
        "name": tool.name,
        "description": tool.description or tool.name,
        "input_schema": tool.inputSchema,
    }
    for tool in listed.tools
    if tool.name in INTENDED
]
```

**A limit that does not choose for you.** The `tools` array accepts up to 256 entries, counting one per wrapped tool and one for the built-in toolset. A server with 255 tools fits beside the toolset, and declaring all of them admits 255 names and descriptions of untrusted text.

**A default to change.** Custom tools default to `always_allow`, whereas the MCP toolset defaults to `always_ask`. The code above sets no `permission_policy`, so add one to each tool.